Who can a refusal's retry token be tied to on a platform without workspaces? On Claude Models on Google Cloud (Google managed) and Amazon Bedrock, including bedrock-runtime, it is bound to the caller identity. That token belongs to fallback credit, which makes retrying a refused Messages API request on another model cheaper. Besides those platforms, it runs on Microsoft Foundry, Claude Platform on AWS, Claude Models on Google Cloud (Anthropic managed) and the Claude API. Its status is beta on all seven, under `fallback-credit-2026-07-01`.